One hour, written as `Date.now() + 3600000`, is the expiry a SaaS app records when it saves a user's new Zoom tokens in this pattern. The tokens come from trading in the authorization code once the OAuth callback fires, and both are encrypted before they reach the user's row:

```javascript
const { access_token, refresh_token } = await exchangeCode(code);

await db.users.update({
  zoom_access_token: encrypt(access_token),
  zoom_refresh_token: encrypt(refresh_token),
  token_expiry: Date.now() + 3600000
}, { where: { id: userId } });
```

This is the token storage step of the SaaS OAuth guide in the partner-built Zoom plugin, found in Anthropic's knowledge-work-plugins repository.